**Confirming in Python that a new session has async tools on**

To see whether a freshly created Claude Managed Agents (beta) session lets its agent reply during tool calls, print the setting from the session object that the Python SDK returns:

```python
session = client.beta.sessions.create(
    agent=agent.id,
    environment_id=environment.id,
    async_tools={"type": "enabled"},
)
print(session.id, session.async_tools.type)  # sesn_01... enabled
```

The output `enabled` comes from `session.async_tools.type` and reflects the `async_tools` argument. Note that this example leaves out a session budget, the cost limit that is accepted only when the session is created.